Mocked tests pass on Tomás's branch, but he wants proof that his agent's transcripts survive a trip through real object storage. The Claude Agent SDK for Python repository has a live end-to-end suite for its reference S3 `SessionStore` adapter, the unpackaged example class that mirrors session transcripts to a bucket. The suite runs against any real S3-compatible backend and stays skipped until the `SESSION_STORE_S3_*` environment variables are set. A local MinIO container is a quick target:

```bash
docker run -d -p 9000:9000 minio/minio server /data
# create the bucket once:
docker run --rm --network host minio/mc \
    sh -c 'mc alias set local http://localhost:9000 minioadmin minioadmin && mc mb local/test'

SESSION_STORE_S3_ENDPOINT=http://localhost:9000 \
SESSION_STORE_S3_BUCKET=test \
SESSION_STORE_S3_ACCESS_KEY=minioadmin \
SESSION_STORE_S3_SECRET_KEY=minioadmin \
    pytest tests/test_example_s3_session_store_live.py -v
```

Every run picks a random key prefix and deletes everything under that prefix on teardown, so Tomás has no leftover test objects to remove.